How many tokens went in, how many came out and how many involved the cache are numbers that a hill-climbing eval of a Claude-powered app keeps for every single case. A summary line with one overall score contains none of them, so a runner limited to that line falls short. In `/claude-api hillclimb`, these input, output and cache token counts make up the per-case `usage` field, which each eval run is required to capture.